A continuous improvement engineer suspects that weak machines cluster in one corner of her shop, and a table of numbers doesn't show it. She has a PDF drawing of the building.

The `daily-production-report` skill in the Claude for Manufacturing plugin can use it. When a plant has a floor plan on file or attaches one, the skill draws each machine's OEE (overall equipment effectiveness), availability and downtime on a schematic of the floor, placed where the machine sits.

Setup happens once. The user attaches a PDF or image, which is read once in the setup turn and never stored. A person confirms the layout, and it is saved in the `### Floor layout - <site>` section of the plant profile, also called the plant setup page. Both the layout and the plan are optional inputs.